**`daily-production-report` and stale data**

The `daily-production-report` skill, part of the Claude for Manufacturing plugin, states that a production report built on stale data "is worse than no production report, because it gets believed and acted on." From this it instructs Claude never to silently reuse yesterday's data. The skill also covers the opposite timing problem. A data source whose timestamps run later than the current time carries the flag `future_timestamp`, and Claude is told to say that its dates can't be trusted and to give it no age.